**Where to learn Claude Code through courses or community**

A person who wants to study Claude Code at their own pace and at no cost can take the course Claude Code 101, which is one of the free courses on Claude Academy (academy.claude.com). Someone who would prefer tips and support from a community can join Anthropic's Discord server through www.anthropic.com/discord. Courses are the role of the first resource, and community help is the role of the second.